**Q: If I open the road trip planner quickstart and ask Claude to get it running, what is Claude told to do first?**

The CLAUDE.md file in `managed-agents/roadtrip-planner` (in `anthropics/claude-quickstarts`) gives Claude an order of work for any request to set up, run or debug the app. First, Claude invokes `/claude-api`. That loads the Managed Agents API reference, covering agents, environments, sessions, events, vaults, credentials and webhooks. Claude is told to treat that reference as the source of truth for any SDK call it writes or edits there, with the instruction "Don't guess field names."

Second, Claude reads `skill.md` and walks you through it in order. That file holds the key signups, the provisioning step, a pointer to the four README steps, and the debugging table.